**Building an alert for reasoning lost to an older model**

Monitoring that watches for 400 responses or for the diagnosis header will miss a Claude API conversation moving from Claude Fable 5.1 to Claude Fable 5 or Claude Opus 5. As of 2026-09-03, neither `prefix_mismatch_behavior` mode rejects that request, and the header is reserved for the check on edited histories. The usable signal requires the preserved-thinking beta header: each thinking block left out of the call is then listed with its `path`, as type `thinking_dropped` with reason `model_binding_mismatch`.